**New review rules don't apply to the pull request that adds them**

Adding or editing `review-security.md` in a pull request doesn't put the new rules into that pull request's review, even when `REVIEW.md` already has the line `@review-security.md`. Claude Code's Code Review ignores a pull request's own changes as a source of review instructions and takes the root `REVIEW.md` and each included file from one commit. What counts is the merged copy, so land the included file first on the branch from which `REVIEW.md` is read.